Caregiver shift swaps at a home-care agency are handled by an internal Claude assistant in a safeguarded workspace. A developer proposes pasting clients' medical visit notes into the prompts to improve matching, reasoning that extra safeguards make this the best place for such data.

The reasoning points the wrong way. The workspace uses Enterprise Frontier Safeguards (EFS), which is in beta on Claude Models on Google Cloud (Anthropic managed). EFS is not a HIPAA-eligible service, and a Business Associate Agreement (BAA) with Anthropic doesn't cover it. Protected health information (PHI) must not be sent to any workspace that uses EFS. Because EFS applies to every request to every model in the workspace, no request there is exempt. The visit notes stay out of these prompts, and any workload with PHI goes to a separate organization with HIPAA readiness turned on.